A developer whose mocks or traces went quiet on `anthropic` Python SDK 1.x does not need a new instrumentation dependency. The existing tools patch `httpx`, the SDK now uses the fork `httpx2`, and one early call connects the two by making `httpx` resolve to `httpx2`. That call is `httpx2.alias_httpx()`, placed ahead of the tools' imports. Searching for a package whose name ends in `-httpx2` is the wrong direction, and such a name must first be confirmed to be a real, populated release if a project considers depending on it at all.